**A Bundle attachment that forces edits into claude.ai (Claude Tag API, beta)**

Some Bundles, the Claude Tag resources that hold Bundle Domains and repository access, carry an attachment that the beta Claude Tag organization API cannot edit. For such a Bundle, claude.ai is the only place where changes can be made. The API reports this situation with status 400, and the reason given is the attachment itself. The error code that identifies it is `bundle_attachment_not_supported`.

```
error_code: "bundle_attachment_not_supported"
```